**Q: We still have a research agent saved with the old `coordinator` multiagent type. If I list it as a plain worker under a new Claude Managed Agents coordinator, its own delegation settings just get ignored, right?**

They aren't ignored. The save is rejected. Multiagent sessions in Claude Managed Agents (beta) allow one level of delegation: a coordinator, meaning the agent that hands out work, and the roster of agents it hands work to. A roster member must not have `multiagent` set in its own config, and that covers both `multiagent_20261001` and the older `coordinator` type. When such an agent appears in the roster, `agents.create()` or `agents.update()` fails with a validation error, and the platform never flattens the hierarchy silently. Roster an agent that has no `multiagent` block of its own.